Kwame has just joined a team that builds on Workday, and his laptop is fresh out of the box. His teammates ask Claude for changes to their apps, and he wants to know what to install, and in what order, to work the same way.

The team is using the Workday Developer Agent plugin for Claude Code, which requires a Workday Developer Platform account, so Kwame needs that account first. Setup then has three steps. He downloads the Workday Developer CLI, called `wdcli`, from the Workday Developer Portal, installs it and signs in. Next he installs the Workday Developer Agent extension in VS Code or Cursor and signs in there as well. Last, he installs the plugin in Claude Code. There are two sign-ins along the way, one for `wdcli` and one for the editor extension.